**What happens to a Claude Code session run on a laptop?**

A Claude Code or Cowork session that runs on a user's machine can leave a record accessible through Anthropic's Compliance API. If zero data retention (ZDR) is in effect for that session, the Compliance API does not capture it. A captured record has a default storage period of 6 years, and an organization that sets a finite custom conversation retention period gets that period instead. The Compliance API's name for such a record is a local session transcript.